`content_block_start`, `content_block_delta`, and `content_block_stop` are the events that deliver a single content block in a Claude Messages API stream. A block has one start event, any number of delta events that update it, and one stop event. Every block also has an `index`, which corresponds to the block's position in the `content` array of the final Message.